**Client-side fallback middleware and message threads**

The client-side refusal fallback middleware (beta) in the Claude SDKs changes `model` on a retry and keeps `thread`. A message thread keeps one model, so the retry of a continue request fails with `thread_fingerprint_mismatch`. Send requests through the middleware without `thread`. The SDK tool runner uses a thread by default, so turn its thread off when you combine it with the middleware.